**Where does my question go when I send a document for citing?**

*Is the question part of the document object, or its own thing? C#, trying a tiny test first.*

It is a separate block in the same list. A citations request in the Claude API C# SDK fills the user message's `List<ContentBlockParam>` with a `DocumentBlockParam`, followed by a `TextBlockParam` that holds the question. The document gets a `Source` (for text, `new PlainTextSource("...")`), a `Title`, and citations enabled.

```csharp
var response = await client.Messages.Create(new MessageCreateParams
{
    Model = "claude-opus-5-6",
    MaxTokens = 1024,
    Messages =
    [
        new UserMessageParam
        {
            Content = new List<ContentBlockParam>
            {
                new DocumentBlockParam
                {
                    Source = new PlainTextSource("The grass is green. The sky is blue."),
                    Title = "My Document",
                    Citations = new CitationsConfigParam { Enabled = true },
                },
                new TextBlockParam { Text = "What color is the grass?" },
            },
        },
    ],
});
```

Here `client` is an `AnthropicClient`.